A grant-writing tool serves charities, city offices, small firms and freelancers. Its administrator, Amara, has a customer table with a column for organization kind and another for whether the account is in good standing, and she wants both recorded when customers are registered with the Claude API.

On the beta Create User Profile endpoint (`POST /v1/user_profiles`), both fit inside the `external_user_details` object. `entity_type` says what kind of entity the profile represents: `individual`, `business`, `non_profit` or `government`. `account_status` is the status of the entity's account on the platform: `active`, `suspended` or `blocked`.

```json
{
  "external_user_details": {
    "entity_type": "non_profit",
    "account_status": "active"
  }
}
```

Both fields are optional. `external_user_details` is not accepted under the legacy `user-profiles-2026-03-24` and `user-profiles-2026-08-18` beta headers.